**Quick one: what's the curl command to fetch a Managed Agent from api.anthropic.com?**

This is the documented call for Get Agent, the beta Claude API endpoint that retrieves one Managed Agents agent:

```bash
curl https://api.anthropic.com/v1/agents/$AGENT_ID \
    -H 'anthropic-version: 2026-10-21' \
    -H 'anthropic-beta: managed-agents-2026-04-01' \
    -H "Authorization: Bearer $ANTHROPIC_API_KEY"
```

Set two environment variables first. `AGENT_ID` holds the agent's unique identifier, such as `agent_011CZkYpogX7uDKUyvBTophP`, and `ANTHROPIC_API_KEY` holds your key, which travels as a bearer token in the `Authorization` header. The request is a `GET`, and without a `version` query parameter it returns the agent's most recent version. Claude Platform on AWS and Google Cloud (Anthropic managed) use different URLs and authentication.